An analytics firm uses Claude Models on Google Cloud (Anthropic managed) and wants its reporting agent to run data scripts on the firm's own machines. A developer plans to start the ready-made process from the `ant` CLI, as a colleague did on the Claude API.

That shortcut does not apply here. Self-hosted sandboxes in Claude Managed Agents are available in beta on this platform, but you write your own worker, the process that claims sessions and runs tool calls. The worker calls the Environments Work endpoints directly.

It authenticates with Google Cloud credentials, since environment keys generated in the Claude Console don't work there. Grant its identity `roles/claude.user` on the project, a role that includes every permission a worker needs. Give the worker the environment ID and a worker ID that no other worker uses, and send that worker ID in the `Anthropic-Worker-ID` header each time it polls for work.